**Q: How do I turn on cache miss explanations for Claude API calls?**

Include the `diagnostics` object on a Messages request. Doing so opts you in to cache diagnostics, the Claude API feature that compares consecutive requests and finds where the prompt prefix diverged, so you can see why a prompt cache missed. Anthropic's guidance is to send the object on every turn, not just once, and to set `previous_message_id` to `null` on the first turn. The feature is out of beta.